Status 421 shows up whenever Claude calls a publishing house's style guide tool. The developer had already put the public connector hostname on the server's list of accepted names, and the refusals continued.

The tool is a Model Context Protocol (MCP) server behind an MCP tunnel in Claude Enterprise. Through the tunnel, the `Host` header holds the host and port of the route's internal URL, the address where the proxy reaches the server. An example is `docs-mcp.example.corp:8080`. A server that doesn't allow that value refuses the header with 421.

The proxy logs this as `request completed` with status 421 and returns the server's response unchanged, so the correction belongs in the server's settings. Add the internal host together with its port, such as `docs-mcp.example.corp:8080`, to the server's allowed hosts.